A chief credit officer notices that her analysts reach conclusions slowly and unevenly. Numbers sit in one system, documents and news in others, and borrowers get a close look only at the annual review. She wants to know what putting these inputs in one place is supposed to change.

The Claude marketplace listing for Moody's Credit MCP makes a specific claim on this point. It says that bringing structured and unstructured credit inputs together in a single interface enables faster data-to-insight workflows. Unstructured inputs here are materials like company filings, earnings transcripts and news.

The listing adds that this supports more rigorous, consistent credit assessment, along with continuous monitoring of entities, markets and portfolios. Those are the listing's own stated benefits, and they line up with her three complaints: speed, consistency and the gaps between reviews.